Before bringing AI into a task such as outlining a presentation, a person can get clear on two things: what they are trying to accomplish, and what kind of work it takes to get there. In Claude Academy's AI Fluency Framework Foundations course, that prior clarity about goals and work is called Problem Awareness. It belongs to Delegation, the AI Fluency competency of deciding which work to keep, share with AI, or hand to AI.